"Restrict verified-domain connectors to your enterprise" is a setting that controls which Claude accounts can be linked to a work Microsoft 365 account through Claude's Microsoft 365 connector, the Anthropic-hosted integration for Outlook, SharePoint, OneDrive and Teams. Once an admin turns it on, members can no longer connect their work Microsoft 365 account to a Claude account that sits outside the organization.